A chat that reads successfully through Anthropic's Compliance API yet has no message content may be one that its user deleted in claude.ai. User deletion leaves the chat readable, so code that waits for a 404 to detect it will miss the event. The messages are not returned, but the chat record is, and the sign of the deletion is a populated `deleted_at`.